To stop one requestor from reading another's MCP tasks, a receiver SHOULD refuse `tasks/result`, `tasks/get` and `tasks/list` requests that target tasks belonging to a different session or auth context. That check rests on two recommended bindings. Where authentication is in use, a task is tied to its authentication context, and where sessions are supported, it is tied to the creating session. These recommendations for scoping task IDs come from SEP-1686 (Tasks), the Model Context Protocol proposal created 2025-10-20 and preserved as a history of the experimental feature in the `2025-11-25` specification.